**Q: I assumed Claude Code always falls back to the last policy it downloaded. Yet my laptop, offline all weekend, now says `no remote policy applied`. Why?**

The fallback works only when Claude Code has cached settings it can still apply. If the "Remote managed settings failed to load" warning appears and there are none, Claude Code runs the session without server-managed settings (the policy your organization serves remotely), and the line reads `no remote policy applied`.

Two examples lead there: the machine hasn't fetched the settings yet, or it last fetched them more than 24 hours ago. A weekend offline fits the second. When a usable cache does exist, the line reads `using cached policy`, and the session follows that policy except for the withheld environment variables.